**Q: Caching is on, but my usage shows zero cache reads. The only thing that varies is a short status line opening my system prompt. Could something that small be the cause?**

Yes. A line that changes at the front of the system prompt defeats prompt caching, however short it is. Anthropic measured this on August 18, 2026, with a 20-issue triage job on Claude Sonnet 5 and the 5-minute cache. With a 25-token status line in that position, a run read nothing from the cache and cost $4.24 USD on average ($4.12 to $4.47 USD across three runs). That was more than the same job cost with caching off. With the line at the end of the newest user turn, after the last cache breakpoint, a run cost $0.59 USD.